**Q: Allowed values for `materiality` in the litigation-legal plugin's `/matter-update`?**

There are four: `reserved`, `disclosed`, `monitored` and `none`. The `/matter-update` skill, part of the litigation-legal plugin in Anthropic's anthropics/claude-for-legal repository, logs new developments on a matter and refreshes its row in the matter log. For a substantive event, meaning new facts, a key document or a merits ruling, the skill's prompt shows the current value, lists the four options and asks whether to change it:

```
This event is substantive. Does it push `materiality`? Current: `[current]`. Options: `reserved / disclosed / monitored / none`. Change?
```

The `[current]` placeholder stands for the value that the matter carries at the time of the update.